**The awards on my grant list add up to a huge sum, so my pipeline looks great. Why does the card at the top of Claude's chart show something different?**

That is the expected-value card, and on Claude's grant options chart in Claude.ai it is the one number that accounts for realism. The raw total of all the awards doesn't. Compare the two figures: the gap between the expected value and the raw total tells you how much of your list is lottery tickets.

If Claude filled in the success rates itself because no spreadsheet was attached, keep in mind that those rates are roughly right for major federal mechanisms but less certain for foundations that don't publish them.